A PR consultant named Renzo has four jobs for a hotel-booking client this month: unveiling a new app, explaining why reservations went offline, profiling a happy hotel owner, and ghostwriting the CEO's essay on travel trends. He wants a quick reference for how each should feel.

The brand-review skill in Anthropic's Marketing plugin includes a tone-by-situation guide, since tone adapts to context while brand voice holds steady. It recommends:

- Product launch: excited, confident, forward-looking
- Incident or outage: transparent, empathetic, accountable
- Customer success story: celebratory, specific, crediting the customer
- Thought leadership: authoritative, nuanced, evidence-based

Applied to Renzo's list, the app announcement looks ahead with confidence, the outage note is open about the failure and takes responsibility, the profile gives the hotel owner the credit with concrete detail, and the CEO's essay rests its views on evidence.